**Q: I'd like people to sign in with Google instead of us copying a key file to every laptop. But isn't it unsafe to put the OAuth client secret in the Admin Console?**

Google does not treat the secret of a Desktop-app OAuth client as confidential, so the Admin Console can set it.

For Claude Desktop on 3P (third-party inference) with Google Cloud's Agent Platform, formerly Vertex AI, set two string keys, both available since version 1.2581.0. `inferenceVertexOAuthClientId` takes the ID of a Desktop-app Google OAuth client and enables Sign in with Google instead of a credentials file. `inferenceVertexOAuthClientSecret` takes that same client's secret. This approach suits users who have Google Workspace or Cloud Identity accounts, and they sign in inside the app.